Grant proposals drafted by a nonprofit's writing agent on Claude Opus 4.7 are accurate but read stiffly. The lone developer wants better prose, prefers to stay in the Opus 4 series and has one afternoon for the change.

Claude Opus 4.8 is the most capable Opus 4 model: highly autonomous, strong on long-horizon agentic work, knowledge work and memory, with clearer, warmer writing. It has the same API surface as Claude Opus 4.7, so the move has no new breaking changes. The work is swapping the model ID to `claude-opus-4-8` and re-tuning the prompts.

Years of past proposals fit in its 1M context window, billed at standard pricing with no long-context premium. The Python SDK can confirm the window through the Models API:

```python
m = client.models.retrieve("claude-opus-4-8")
m.max_input_tokens   # context window (int)
```